Editors at a cookbook imprint work through entire manuscripts in very long agent sessions. After upgrading, the operator gave the server more memory and raised a request size cap so that those sessions would fit. What happens to them on the previous version?

In self-hosted Claude Managed Agents, a session that has outgrown the old release's limits ends permanently at its next turn after a rollback. Carry the limits into the old configuration to avoid that.

Repeat the server's current memory limit in `server.resources.limits.memory` on Kubernetes, or on the server's service in the old `docker-compose.yml` on Docker Compose. If `limits.max_event_read_bytes` or `limits.max_model_request_bytes` was raised, copy the value. Skip those two settings when returning to 0.16.x or earlier, which doesn't start with either one.